If a stream event is dropped, duplicated or damaged when Claude has finished thinking but has not started any text or tool call, Claude Code doesn't show its incomplete-response notice. It issues the request again instead. Should the new streams fail in the same manner, the turn ends with one of two messages:

```text
Part of the response never arrived and no response was produced. Try again.
The response stream was malformed and no response was produced. Try again.
```